**Quick rule of thumb for when to keep a paginated walk open after a local session 503 in the Compliance API?**

Read the last sentence of the message. On the endpoints for local sessions (those run on users' machines), two bodies end in `Try again shortly.`: the one about the index being unavailable and the one about captured content being unavailable. For those, retry with exponential backoff and resend the same `page` cursor, since the failed request gave you no data.

The body about retention overrides ends in `Try again later.` That condition can persist for an extended period, so don't keep the walk open waiting for it.

One exception applies: a captured content error that keeps recurring on the messages endpoint, for an organization using a customer-managed encryption key, should be treated as persistent.